**The Celayix plugin for Claude**

Celayix is a plugin listed in the Claude marketplace and made by Celayix itself. Its purpose is to let a user query Celayix workforce management data directly from an LLM (large language model). The data it covers falls into seven areas: employees, shifts, customers, sites, services, time off and qualifications.

The plugin works as a bridge. It connects the user's LLM to an MCP server that Celayix hosts, and once that link is in place the user can put questions to the LLM in ordinary language. Two sample questions that Celayix gives are "show shifts for next week" and "who are our active customers?". The first concerns shift data and the second concerns customer data, both of which are among the seven covered areas.

In the marketplace the plugin carries the developer tier "Verified". Anthropic gives that label a specific meaning: Verified plugins come from developers whose identity Anthropic has verified. The label is therefore a statement about who built the plugin, and in this case the verified developer is Celayix, the company whose workforce management data the plugin reads.